Memory use matters when the file going to the Claude API is big. The Anthropic Ruby SDK can upload such a file without paging it into memory, and the same approach transmits the file's name. Afterward, the ID of the upload is read from `file_metadata.id`. The value type that gives this behavior is a `Pathname` instance, available after `require "pathname"`.

```ruby
anthropic = Anthropic::Client.new
require "pathname"

path = Pathname("/data/large-report")
file_metadata = anthropic.files.upload(file: path)
puts(file_metadata.id)
```